`listSessionSummaries(projectKey)` is an optional method on a Claude Agent SDK `SessionStore`, the adapter for mirroring transcripts to external storage. The helper `listSessions({ sessionStore })` calls it to read metadata for all sessions in a single call. The summaries it returns are ones your adapter maintains inside `append`, as transcript batches are written. When the method is undefined, the SDK lists sessions by calling the store's `listSessions` and then `load` for each session. In TypeScript:

```typescript
listSessionSummaries?(projectKey: string): Promise<SessionSummaryEntry[]>;
```